A `localhost` page in the built-in browser of Claude Desktop on third-party (3P) gets special handling when Claude uploads files during a local Code session, which is possible in version 19.39161.0 or later. Most uploads from the session's folders to such a page go ahead without the user's approval. This holds in every permission mode, so it isn't limited to Auto mode and bypass permissions mode.